**I get the colors in `claude agents`, but why are some icons `✻` and one of them `✢` with a timer beside it?**

In Claude Code's agent view (research preview), shape and color say different things. Color and animation give the session's state, while shape tells you about its process. A `✻`, or the animated `✽`, means the session's process is running or the session needs your input.

The `✢` belongs to a `/loop` session, one that runs on a schedule, while it sleeps between iterations. Its row displays the run count and a countdown:

```text
✢ playtest level 3          all checkpoints cleared ×12                in 4m
```

Here `×12` is the run count and `in 4m` is the countdown.